**Next run times and form field order in 0.3.299**

When a host's transport loses the key order of JSON objects, a form's fields no longer arrive in the sequence that the MCP (Model Context Protocol) server listed. Release 0.3.299 of the TypeScript Claude Agent SDK addressed this by sending the ordered field names on the `elicitation` control request as `property_order`. That release also let hosts read when a cron job runs next: CronCreate and CronList outputs could include an epoch-millisecond value, the optional `nextFireAt`.